Authorizing with Linear and serving HTTP routes are kept in separate files in the Linear × Claude Managed Agents quickstart from the claude-quickstarts repository. The Bun server and its routes belong to `src/main.ts`. Token storage and the Linear OAuth flow, in which `state` can be used only once and the request sets `actor=app`, belong to `src/oauth.ts`.